**Q: The MRTR examples I've seen for MCP have no `_meta` in them. Can I skip it, at least on the retry?**

You can't. The Multi Round-Trip Requests (MRTR) examples in the 2026-07-28 Model Context Protocol specification leave out `_meta` only for brevity. Every request MUST include the required `_meta` fields. An MRTR exchange involves two client requests, the initial one and the retry that carries the input the server asked for, and the rule covers both.

The `_meta` request metadata consists of keys such as these:

- `io.modelcontextprotocol/protocolVersion`
- `io.modelcontextprotocol/clientInfo`
- `io.modelcontextprotocol/clientCapabilities`

If you copy a shortened MRTR example into your client, add the required `_meta` fields before sending it.